An operations lead at an insurer maintains an old onboarding document that tells new hires to install several small healthcare add-ons one by one. The instructions still work, and he asks whether he needs to change them.

He should. The v1 per-skill and per-server plugins of Claude for Healthcare (GitHub repository anthropics/healthcare) are `prior-auth-review`, `fhir-developer`, `clinical-trial-protocol`, `cms-coverage`, `icd10-codes`, `npi-registry` and `pubmed`. They remain installable, but only as deprecated aliases, meaning old names that resolve into the single `healthcare` plugin. That is why his instructions still succeed. The README tells users to switch to `healthcare@healthcare` and warns that "the aliases will be removed in a future release." He can replace the separate install steps with these commands:

```bash
/plugin marketplace add anthropics/healthcare
/plugin install healthcare@healthcare
```